**Stray `>` and `<` around task descriptions**

The sample output of the Claude Cookbook orchestrator-workers recipe prints each subtask description with an extra `>` in front and an extra `<` at the end, as in the line that begins `>Write a detailed, feature-focused description`. Those characters are remnants of the `<description>` and `</description>` tags, each cut one character short by a fixed slice:

```python
current_task["description"] = line[12:-13].strip()
```

The line belongs to `parse_tasks()`, the recipe's Python parser for the orchestrator's task list.